**Lookup table: admin tasks in a Claude Console organization**

Programs administer a Claude Console organization with a Console Admin API key (an organization-owned secret) or with an access token that has the `org:admin` scope. Some tasks are tied to one of them.

| Task | Credential rule |
| --- | --- |
| Manage service accounts and federation | Token only; a key can't |
| Perform sensitive actions, such as inviting members | Token only, by default |
| Read the Compliance API's Activity Feed | Key only; a token can't |

The Activity Feed lists organization-wide activity events. Its row has a timing condition: the Compliance API must be enabled before the key is created. An earlier key can't read the feed and needs to be replaced with a fresh one.

The next table maps other tasks to the API that a Console Admin API key calls for each.

| Task | API |
| --- | --- |
| Manage members, invites, workspaces, and Developer API keys | Admin API |
| Report token usage and cost | Usage and Cost Analytics API |
| Report usage and cost (legacy) | Usage and Cost API |
| Report on Claude Code productivity | Claude Code Analytics API |
| Read the organization's rate limits and set workspace limits | Rate Limits API |
| Read the IP allowlist | Admin API endpoints in beta |

Developer API keys are the keys that call Claude, through APIs such as Messages.

Read the Admin API row together with the first table. A key can call the API that handles members and invites, yet sending an invitation counts as a sensitive action, so by default that step takes an `org:admin` token.